**I figured plugin skills in Cowork were fixed. Can our team really bake in our own renewal criteria and all run the same thing?**

They aren't fixed. A plugin skill in Claude Cowork is a starting point, and a few minutes of conversation can customize it or save your work as a new skill:

```
Make what we've done in this task so far into a skill, or edit the /pipeline-review skill with my feedback.
```

From then on it runs with your standards. The customized skill carries your scoring rubric, usage thresholds, and save-play library. Share it so every CSM (customer success manager) and AE (account executive) in the segment runs the same audit.